**Q: I assumed allium-investigation in the Allium plugin was the thing to use for quick lookups, like pulling one number about a wallet. Is that its job?**

A: No, its description points the other way. In the Allium plugin for Claude, `allium-investigation` is for investigating an onchain entity, protocol, market or wallet question with Allium. The listing says to use it "when the task needs a defensible analytical answer rather than a one-off lookup." Wallet questions are within its scope, so the subject matter of your example fits. The difference lies in the kind of answer needed: a single number fetched once is a one-off lookup, while `allium-investigation` is meant for an analysis whose conclusion has to be defensible.